The `content-creation` skill in Anthropic's marketing plugin specifies seven components for a press release. The headline is factual, newsworthy and under 80 characters, and an optional subheadline adds context. The dateline gives city, state and date. A lead paragraph of 2-3 sentences covers who, what, when, where and why. Body paragraphs supply supporting details, quotes and context. The boilerplate, a standardized company description, follows, and a media contact lists name, email and phone.